A researcher who wants Synapse's biomedical data search inside Claude Code starts outside of it, by making the connection in Claude first. The account matters: Claude Code must be signed in with the same Claude account that holds the connection, and running `/login` switches accounts when needed. A restart of Claude Code follows the sign-in. That sequence is the setup for using the Synapse.org connector in Claude Code.